**Long reports that hit the server timeout**

*We generate lengthy reports and use Resumable Messages to continue after the server timeout cuts one off. The resume call includes `fallbacks`. Is that call protected against refusals too?*

It isn't. Server-side fallback, the beta that retries a refused Claude Messages API request on another model, doesn't run on a request that resumes after the server timeout. A request that resumes after reaching `max_tokens` is treated the same way: no fallback model is tried. Having `fallbacks` on the resume call doesn't change that. For the resuming step of your report pipeline, plan for a refusal to come back to your app as it is, and check `stop_reason` for `refusal` there.